`client.beta.sessions.events.stream()` opens the event stream of a Claude Managed Agents (beta) session in Python, and `client.beta.sessions.events.send()` delivers the task as a `user.message` event. The send call sits inside the `with` block, after the stream is open. The client then reads events until `session.status_idle` signals that the agent has nothing more to do. Below, `session` already exists and `task` is the instruction text.

```python
with client.beta.sessions.events.stream(session.id) as stream:
    client.beta.sessions.events.send(
        session.id,
        events=[{"type": "user.message", "content": [{"type": "text", "text": task}]}],
    )
    for event in stream:
        if event.type == "session.status_idle":
            break
```